One of Clara's prospects answered an email two months ago, while another replied last week. Clara, who teaches corporate first-aid courses and tracks both in HubSpot, wants to know how each reply counts.

In the lead-triage skill of Anthropic's small-business plugin, the Engagement dimension runs from 0 to 25 and counts only signals from the last 30 days. Older signals score 0, so the two-month-old reply earns nothing. The points are:

| Signal | Points |
|---|---|
| Email reply in last 14 days | +15 |
| Email open in last 7 days (no reply) | +8 |
| Site visit in last 7 days | +5 |
| >3 outreach attempts, no reply | −5 |

Last week's reply falls inside the 14-day window and earns +15.